Server certificate files for a Claude Enterprise MCP tunnel come as a pair with fixed names. `tls.crt` holds the certificate and `tls.key` holds the key. Each file is PEM-encoded, and the key has no passphrase. These rules, like the rest of the server certificate requirements, apply only in the case where you issue the server certificate yourself.